A function that joins streamed text from the Messages API by looking for `content_block_delta` cannot be pointed unchanged at a Claude Managed Agents stream. Live previews, the Managed Agents mechanism for showing assistant text during generation, use a format of their own. The adapted code should watch for events whose top-level `type` is `event_delta` and read the fragment from their `delta` object, which has the type `content_delta`.